`low` is the lowest effort level on Claude Fable 5.2, where effort sets how much the model thinks and how many tokens it uses. It suits quick back-and-forth, well-specified tasks, and high-volume workloads, with intelligent and fast subagents as one example. On coding evaluations, Claude Fable 5.2 does better at `low` than past models did. Anthropic's testing found its scores close to those Claude Fable 5.1 reached at higher effort.